`drop_block_probe.py --self-test` proves in three requests that the Claude API's preserved-thinking check is running, and it exits non-zero when the check is not. That check validates replayed `thinking` blocks on models such as Claude Mythos 5.2 and Opus 5.5+. The probe and its companion `prefix_diff.py` are both dependency-free Python 3. Credentials are needed only for the probe's live modes, and neither script prints them.